**Am I right that the Pipedrive connector is something Anthropic wrote, and that it can see everything in our CRM once it's connected?**

Neither belief matches the connector's listing in the Claude marketplace. The listing says the official Pipedrive connector for Claude is built and maintained by Pipedrive. On access, it states that Claude works with your live CRM data while respecting the user's existing Pipedrive permissions, so the permissions a person already has in Pipedrive continue to apply. The listing also says the connection uses secure OAuth authentication, OAuth being the standard by which one application is authorised to access another on a user's behalf.